**Q: What can I actually control with a custom role in Claude Enterprise?**

A custom role, a permission set you define when the built-in roles don't fit, sets four kinds of access, and each can differ from the organization-wide default:

- **Capabilities:** which features are on, for example Claude Code and Cowork.
- **Model access:** which Claude models the group can use.
- **Connector permissions:** which connectors the group reaches, and whether it can write through them.
- **Admin permissions:** for a custom admin role, which admin actions it may perform.

These settings apply only to members on a custom role. Members on a built-in role keep every surface, model and connector that is enabled organization-wide.